**Archiving a Claude Platform workspace deletes its files too, right? I'm doing it so the attached user profile can be removed.**

It doesn't. Files and message batch results in the workspace are not deleted by archiving, and once the workspace is archived you can neither download nor delete them. The time to act is beforehand.

For each workspace that has the user profile (the end customer's `uprof_` record) attached:

1. Take out whatever you still need.
2. Delete anything you have to erase.
3. Archive the workspace. This step is irreversible and stops all requests through it.

Deleting the user profile afterward won't clean up for you either, since that delete leaves workspaces and their stored data in place.